"Where do we even begin?" asks an engineering manager at an online ticket seller. His company has dozens of repositories and time to run an AI model over only some of them this quarter.

Anthropic's post "Preparing your security program for AI-accelerated offense" answers with an order: prioritize by exposure. He should start with code that parses untrusted input, code that enforces an authentication or authorization decision, and code that is reachable from the internet. Those are the paths where a finding is most likely to matter.

The old payment module that nobody has opened since its authors left belongs on the list too. Anthropic says to include legacy code, meaning code that predates current review practices or whose original authors have moved on. Such code often has the least recent scrutiny, so it has the most to gain from a fresh pass.